**Labelling several questions in one response**

Tomás writes an MCP (Model Context Protocol) server for event planning. One tool needs two answers before it can continue, and he must tell them apart when they return.

In the MCP 2026-07-28 specification's Multi Round-Trip Requests pattern, the server replies with an `InputRequiredResult`, whose optional `inputRequests` field is a map. The server assigns the keys, and they MUST be unique within the scope of the request. Each value MUST be an `ElicitRequest`, a `CreateMessageRequest` or a `ListRootsRequest`. One entry looks like this:

```json
{
  "venue_name": {
    "method": "elicitation/create",
    "params": {
      "mode": "form",
      "message": "Which venue?",
      "requestedSchema": {
        "type": "object",
        "properties": {
          "name": { "type": "string" }
        },
        "required": ["name"]
      }
    }
  }
}
```

Tomás gives his second question a different key. The client's `InputResponses` map uses the same keys, which lets him match each answer to its question.